The `=?base64?` prefix and `?=` suffix mark a Base64-encoded header value in SEP-2243, the Model Context Protocol (MCP) proposal for Streamable HTTP headers (created 2026-02-04, Final). Clients MUST use this format, applied to the UTF-8 representation of a tool argument, when the value cannot be safely represented as plain ASCII:

```text
Mcp-Param-{Name}: =?base64?{Base64EncodedValue}?=
```

Both markers are case-sensitive and MUST appear exactly as shown, in lowercase. Servers and intermediaries that need to inspect such a value MUST decode it. For changes after finalization, the current MCP specification is the authority.